Every Monday, the lead engineer of a catering-quote assistant triages two kinds of Claude API findings and files both as bugs. Only one of them is a bug.

A `thinking` block's signature records the model that produced it and the conversation before it. When a chat drops from Claude Fable 5.1 to an older model that cannot read Fable 5.1's blocks, the older model's turns report `model_binding_mismatch`. That entry says the reasoning was unavailable to this model. It does not say the history changed.

A prefix break, reported as `prefix_binding_mismatch`, is different: the harness edited something ahead of the block, and the code needs fixing.

The first kind belongs in the report as *reasoning lost by routing*, with the number of conversations and turns affected, listed beside the prefix breaks. The product owner then decides whether that loss is acceptable.